The AWS Serverless plugin, listed in the Claude plugin marketplace, adds two things to Claude. The first is knowledge of four AWS services: AWS Lambda, API Gateway, EventBridge and Step Functions. The second is an MCP (Model Context Protocol) server, which the listing says enables direct interaction with the user's own AWS serverless resources.